An estimated $0.09 on Claude Haiku 5.5 or $2.79 on Claude Opus 5.5, both at list prices, is what it costs to have a model read twenty example agent sessions in one of Anthropic's cookbook exercises. Claude Haiku 5.5 is the default choice. That step lasts roughly ten minutes and is the sole model call stage; the two parts before it finish offline within seconds. It is Part 3 of `CMA_agent_security_review.ipynb`, a Claude Managed Agents notebook in the claude-cookbooks repository.